**Two side effects of tagging an Azure key for Claude**

Preparing an existing Azure Key Vault key for Claude CMEK (customer-managed encryption keys) changes more than one tag. Afterward the key permits only `wrapKey` and `unwrapKey`, and the current version's earlier tags are replaced. A tag such as `team=finance` survives only if you list it next to the organization tag, which contains your lowercase Anthropic organization ID:

```bash
az keyvault key set-attributes \
  --vault-name <your-vault-name> \
  --name <your-key-name> \
  --ops wrapKey unwrapKey \
  --tags anthropic-org-<ORGANIZATION_UUID>=true team=finance
```

Both effects come from `az keyvault key set-attributes`, which you run in Cloud Shell or the Azure CLI.